**Pre-send checklist: asking Claude to caption a large batch of product photos**

An online shop wants to send hundreds of catalog photos to the Claude API in one request. Work through these checks first.

1. **Find the model's context window.** The window is the token space for one request, and it is 1M tokens on most Claude models and 200k tokens on some. It must fit the conversation history together with the captions that Claude writes.

2. **Count the images.** A single request accepts up to 600 images or PDF pages. On a model with a 200k-token window the cap is 100. A batch of 450 photos is within the cap on a 1M-token model, but on a 200k-token model it needs at least five requests.

3. **Consider request size separately.** Many images or large documents might reach the request size limits before the token limit, so passing the image count doesn't guarantee that the request fits.

4. **List everything else in the request.** The photos share the window with the system prompt, any tool definitions and every other item in `messages`, such as tool results or a style guide document. The output of the turn counts too, including extended thinking if it is enabled.

5. **Estimate the tokens.** Run the request through the token counting API before sending it.

6. **Check the price.** Long-context requests are billed at standard pricing on every model except Claude Haiku 5.5, where a prompt over 100,000 tokens costs more. If that model is the choice, compare the estimate from step 5 with this threshold.

7. **Record the real figures.** Each response reports actual consumption in its `usage` field, which helps in sizing the next batch.